A backend developer at a small accounting software company wants Claude to produce a real Excel workbook. Her first idea is to name the capability with the plain string `"xlsx"`, but she is unsure what shape to use.

She needs Claude Skills, which let Claude create Excel, PowerPoint and PDF files. In the Claude Cookbook notebook "Claude Skills for financial applications" (October 15, 2025; Python, Anthropic SDK 2.0.0 or later), an Anthropic-provided Skill is specified as an object inside a list, with three keys:

```python
[{"type": "anthropic", "skill_id": "xlsx", "version": "latest"}]
```

The `type` is `"anthropic"` for a Skill that Anthropic provides, `skill_id` names the Skill, and `version` is set to `"latest"`. The list brackets stay even for a single Skill. The notebook passes this list as the third argument to its own helper function, `create_skills_message`, after the client and the prompt.